Before wiring anything into a pipeline, Ben, a freelance DevOps contractor, wants to try editing a client's bot identity by hand from a terminal and see what comes back.

This curl pattern calls the Claude API's Update Service Account endpoint:

```bash
curl https://api.anthropic.com/v1/organizations/service_accounts/$SERVICE_ACCOUNT_ID \
    -H 'Content-Type: application/json' \
    -H 'anthropic-version: 2026-10-21' \
    -H "Authorization: Bearer $ANTHROPIC_API_KEY" \
    -d '{}'
```

`$SERVICE_ACCOUNT_ID` holds the ID of the account to update, and the `anthropic-version` header is optional. The variable name `ANTHROPIC_API_KEY` can mislead: the Bearer credential must be an OAuth access token with the `org:admin` scope, from `ant auth login --scope org:admin` or a workload identity federation rule, and an Admin API key is not accepted. The `{}` body omits both fields and leaves them unchanged; Ben adds `description` or `organization_role` to make an edit.